**List cost: the yardstick for a session budget**

List cost, a term from Claude Managed Agents (beta), is the dollar total that builds up as the platform continuously prices everything a session consumes at public list rates. A session budget, the optional spend ceiling set at creation, is compared against this total. Contracted prices play no part in the comparison. When an organization has negotiated discounts, its session still reaches the cap at the moment the list-price total does, and the amount actually billed might be lower than the cap.